Headers that stay visible while scrolling, color shading that reveals patterns, and menus that filter the data each correspond to a named Excel feature: frozen panes, heat maps and dropdown filters. A user who wants one of them in a spreadsheet generated by the Claude app should mention it explicitly, as in "include dropdown menus for filtering". The same approach works for data bars, conditional formatting, clickable links, cell comments, formulas and charts, all of which Claude can add, among others.